**Worked Example: From a Runtime Error to a Coverage Report**

Suppose a developer has added the Dart and Flutter plugin to Claude. The plugin includes the Dart MCP Server, which runs on the developer's own computer, along with a set of skills. The developer's Flutter app throws an error in a class that calls an external API. One way through the problem uses four of the plugin's skills.

1. **Repair the failure.** The dart-fix-runtime-errors skill relies on get_runtime_errors and lsp to fetch the active stack trace, find the line that fails and apply a fix. It then uses hot_reload to verify that the error is resolved.

2. **Mock the API.** The class depends on a complex external service, which is the situation dart-generate-test-mocks is meant for; databases are another example of such a service. This skill defines and generates mock objects for the external dependency with `package:mockito` and `build_runner`.

3. **Add unit tests.** Fixing a bug is one of the two occasions for dart-add-unit-test, and creating new logic is the other. Using `package:test`, it writes and organizes unit tests for functions, methods and classes, with the aim of keeping the code correct and free of regressions.

4. **Collect coverage.** Last, dart-collect-coverage gathers coverage using the coverage package and creates an LCOV report.

The order shown here is this example's own. Each skill has a separate description, and a different task could call for only one of them.